**What happens after you return a programmatic tool result**

One answer does not always finish the job. When a script from a model like `claude-opus-5-6` receives your tool output on the Claude API, it proceeds from the point where it stopped. If it needs further tool calls, your client gets new `tool_use` blocks and another pause. If it runs to the end, the model carries on with its turn. A client must handle either outcome for every continuation response in programmatic tool calling, which requires a code execution tool version of `code_execution_20260120` or newer.